A manufacturer's developer wants uploaded drawings screened before Claude reads them. She runs the connection test against her screening server, gets an allow verdict, and is ready to report that uploads are covered.

That result doesn't support the conclusion. In Inference hooks, the Claude Enterprise feature that holds items for a verdict from an AI security server, file checks are in beta and reach the server as file frames, a different frame type from prompts. **Test connection** sends a synthetic test prompt and no file frame. A verdict from it establishes only that the server responded. It says nothing about whether the server inspects file frames or whether it accepts large request bodies. She should treat both as unconfirmed, and add her rules for the file frame to the server before turning on **Check files**.